**Planning conversation: tools for a supplier price tracker**

*Dana:* The tracker is an agent on the Claude API. It needs this week's announcements from our suppliers, and those are newer than Claude's training cutoff.

*Ravi:* Web search covers that: news, current events, recent docs. Where we already have a specific URL, web fetch gets its content. Claude issues the query or the URL, Anthropic executes it, and the results come back with citations.

*Dana:* How much do we have to build for those two?

*Ravi:* No execution code. They're server-side tools, like code execution, so they run entirely on Anthropic infrastructure. We declare them in `tools` and Claude takes it from there.

*Dana:* One supplier shows prices only inside a web app where you click through menus.

*Ravi:* That's a visual interface, so it's a job for computer use. Claude takes screenshots and sends mouse and keyboard commands. We have a choice there: self-host it client-side and run the environment ourselves, or use the server-side, Anthropic-hosted form.

*Dana:* Last piece. We compare prices against our catalog tool, one lookup after another for hundreds of products, and each response is long.

*Ravi:* Both signs point to programmatic tool calling, where Claude writes a script that calls tools as functions inside the code execution container. It's the choice over standard tool use when there are many sequential calls, or when bulky intermediate results should be filtered before they hit the context window.